**HIPAA-ready Claude Enterprise organizations and their seat types**

HIPAA-ready Claude Enterprise organizations are provisioned with two separate seat types: Chat and Chat + Claude Code. They are not eligible for the single Enterprise seat billing model, in which one seat type covers Claude on web, desktop and mobile as well as Claude Code. This makes them an exception to the seat model that applies to other new Enterprise plans.